A sales director named Tom receives a contract memo that the legal team produced with AI help. It reads as polished, and he asks whether he can forward it to the counterparty without waiting for a lawyer to look at it.

If the memo came from Claude for Legal, the set of legal plugins in the anthropics/claude-for-legal repository, the answer is no. Its README states that every output "is a draft for attorney review — not legal advice, not a legal conclusion, not a substitute for a lawyer." A lawyer reviews, verifies and takes professional responsibility for anything that leaves the building. According to the README, the plugins make that review faster and do not replace it. Tom's memo goes to an attorney first, and that attorney answers for what is eventually sent.